**Q: Checking my understanding of the claude-tag-oncall handoff: a problem only shows up under Incidents if it triggered a high-urgency page or someone formally declared it?**

That's right. The report template of the `oncall-handoff` skill in Anthropic's claude-tag-oncall plugin accepts exactly those two qualifiers, a high-urgency page or a formal declaration, "nothing else." Each qualifying incident gets one block, and the blocks are ordered newest first. A block is four lines long, covering what happened, impact, cause and fix, and what to watch for. The template is firm about the cap: if a fifth line is needed, "the incident deserves a postmortem, not a longer block."